The internal communications editor at a retail group wants to change what the screens in regional offices display, without asking each office to do it. The offices are Zoom sub accounts that use Zoom Rooms.

Those APIs are grouped under the name Digital Signage, and the classic Zoom OAuth scope `room:master` includes them. A scope is a named permission an app requests; this one is described as "View and manage sub account's Zoom Rooms information" in the classic scopes reference of the Zoom plugin in anthropics/knowledge-work-plugins. Its signage management APIs let an app add, update and delete content folders, and add, update and delete library playlists. The list also has:

- Update a Digital Signage content item attributes
- Delete a Digital Signage content item
- Add a digital signage URL
- Update E911 digital signage